Recreating a stored OAuth credential is unnecessary when its tokens change in Claude Managed Agents (beta). The existing credential in the vault (the MCP server credential store) can be rotated in place, for example after a token refresh. Send an `auth` array containing `'type' => 'mcp_oauth'`, the replacement `access_token`, an `expires_at` that is later than before, such as `'2026-05-15T00:00:00Z'`, and `'refresh' => ['refresh_token' => 'xoxe-1-new-...']`. The PHP SDK call that accepts it is `$client->beta->vaults->credentials->update($credential->id, vaultID: $vault->id, auth: [...])`.